**Q: Getting `org_member_limit_exceeded` when inviting someone, yet our member count is below the limit. Why?**

Pending invites are the likely reason, because they count toward the limit. The Create Invite endpoint of the Claude API (`POST /v1/organizations/invites`) returns HTTP 400 with `org_member_limit_exceeded` when the organization has reached the member limit that Anthropic set for it. An invite whose `status` is `pending` is counted even though the person has not accepted it yet.

To compare your organization with the limit, add the pending invites to the current members. A batch of invites that nobody has accepted can bring the organization to the limit while the number of joined members is still lower. The code appears in the response body as the value of `error.details.error_code`.